A wrongly declared type in a TRES Finance export query produces `Variable '$X' of type 'A' used in position expecting type 'B'`, cured by declaring `$X` as `B` and validating again. A filter the query lacks produces `Unknown argument 'X' on field 'Y'`; the filter is dropped or moved to a query exposing it, often `transaction`. A variable with no matching argument produces `Variable '$X' is never used`, so it is removed or wired to a real argument. These fixes come from the tres-report-create skill's error-to-fix table in the TRES Finance plugin for Claude Code, which claims to cover every failure mode seen against production.